A pull request to the Anthropic Terraform provider can carry a breaking change and still escape a blocking finding in only two situations: when it moves an error from apply time to plan time, or when it migrates existing Terraform state along with the break. The burden of proof lies with the pull request, which must demonstrate every condition attached to its case. Unmet or undemonstrated conditions make the change an ordinary break, and whatever exceeds the scope of the case is handled that way too. These exceptions are the "Two allowed cases" in REVIEW.md of anthropics/terraform-provider-anthropic.